**I want to port about 80 regexes from our old linter into the security-guidance plugin for Claude Code. Any limits?**

Two limits affect that plan. First, the plugin loads up to 50 custom rules for its per-edit pattern check, the string match that scans content Claude writes to a file. Those rules live in `.claude/security-patterns.yaml` or its `.yml` or `.json` equivalent, so 80 separate rules exceed the cap and you need to pick or consolidate.

Second, it skips any regex that looks prone to catastrophic backtracking, where matching time blows up on certain inputs. Rewrite such expressions as simpler Python regexes, or use the `substrings` field in place of `regex` when literal text is enough.